A team that generates marketing sites for small restaurants runs many agent sessions a day on its own infrastructure. It has been launching the command-running process by hand on a shared build server that also stores deployment secrets.

In self-hosted Claude Managed Agents, that process is a worker, which runs the agent's shell and file tools. The worker doesn't isolate the agent's `bash` shell, so the surrounding runtime has to do it.

Two setups handle this per session. The Docker Compose stack and the `cma-sandboxes` Helm chart start each session's worker in a container or pod of its own. The team can adopt either one.

If it continues to start workers itself, each should run in a disposable container or VM that holds nothing worth protecting. A shared build server with secrets on it doesn't qualify.